A mobile banking app's platform team ranks Claude's Slack access by reach, and a set containing the design-system repository scores as "unused." This Python check produced the score:

```python
client = anthropic.Anthropic()

targets = client.beta.organization.claude_tag.bundles.targets.list(
    "capp_011CZkZjLP1cWxj5EtMmdgbq"
)

for target in targets:
    print(f"{target.id}: {target.type}")
```

It printed nothing. The ID names a Claude Tag Bundle, a named set of access such as connectors and repositories, and the call is part of the Claude Tag API beta for Claude Enterprise organizations only.

Empty output means no channel or workspace attachments, and nothing more. Targets omit attachments to Slack defaults, the organization-wide values set in claude.ai, and to rules that attach a Bundle to channels by name. A Bundle with zero or one target might still be attached in those ways. Before scoring it, the team should check claude.ai for these other attachments.